The `/vendor-ai-review` skill, part of the ai-governance-legal plugin in Anthropic's anthropics/claude-for-legal repository, includes a step called the AI policy consistency check. In this step Claude compares a vendor's AI terms with the team's own AI policy commitments, which are recorded in `~/.claude/plugins/config/claude-for-legal/ai-governance-legal/CLAUDE.md`. The skill instructs Claude to flag every mismatch that it finds, on the ground that when policy and contract disagree, "One of them has to change."